How many threads does a Managed Agents session contain? At least one, because every session has a single primary thread. Beyond it there can be no further threads, or several, and these additional ones are called child threads. To read a specific thread in the Claude API beta, call Get Session Thread with `GET /v1/sessions/{session_id}/threads/{thread_id}`.